**`/v1/organizations/` routes are exempt from the workspace ID**

`/v1/organizations/` marks organization-level routes on Claude Models on Google Cloud (Anthropic managed), and paths that begin with it don't need a workspace ID. User profile routes at `/v1/user_profiles` share the exemption. The general rule for the beta SDK clients is an either-or: set `ANTHROPIC_GOOGLE_CLOUD_WORKSPACE_ID` or set the base URL in `ANTHROPIC_GOOGLE_CLOUD_BASE_URL`. A client that has neither raises an error.